`test-fixtures/corpus/postmortems/PM-INC-2037.md` is a test fixture in the GitHub repository anthropics/oncall-kit, which holds Anthropic's On-Call Kit, a reference implementation for putting Claude in a team's incident channel. The file is a short sample postmortem, meaning a write-up of an incident after it ends. Its heading reads:

```
# Postmortem: INC-2037 canary skipped (FICTIONAL)
```

That label marks the contents as invented. The incident it describes, in which a pipeline bug skipped the canary step and a bad build went wide, never happened, and Kai, the person named as owner, is made-up sample data.